**Where to set `OTEL_RESOURCE_INCLUDE_HOST`**

`OTEL_RESOURCE_INCLUDE_HOST` supplies the `host.name` and `host.id` attributes that identify the remote machine in telemetry from Claude Desktop SSH sessions. It belongs on the remote machine, in the managed settings file that the session reads, within the same `env` block that turns telemetry on. The copy of Claude Code that the SSH session runs must be v2.1.326 or later.

```json
{
  "env": {
    "CLAUDE_CODE_ENABLE_TELEMETRY": "1",
    "OTEL_RESOURCE_INCLUDE_HOST": "1"
  }
}
```

The example shows only these two keys; the exporter variables go in the same block.